**Briefing: Signed Contracts in the PandaDoc Plugin for Claude**

*Background.* The Claude marketplace listing for PandaDoc describes the plugin as PandaDoc's official MCP (Model Context Protocol) server bundled with prepared skills for NDAs, quotes, approvals, follow-ups, renewals and contract registers. This briefing covers the last two areas, which concern contracts after signature.

*The register.* `pandadoc-contract-register` assembles a register of signed contracts. For each one it records the key terms: the counterparty, the dates, the value and the negotiated provisions. The entries come from metadata that PandaDoc has extracted, and each value carries a label showing how confident it is.

*The renewal digest.* `pandadoc-renewal-radar` narrows attention to signed contracts that are nearing renewal or expiry. Its digest gives the counterparty, the value and the days remaining. To do this it reads extracted renewal fields, among them the renewal action deadline, term lengths and renewal type.

*How they relate.* Both skills rest on extracted contract data, and both report counterparty and value. They differ in scope. The register describes what was agreed across signed contracts, while the digest picks out those with a renewal or expiry approaching. Confidence labels appear in the description of the register, and the days-remaining figure appears in the description of the digest.

*The rest of the plugin.* Five other skills complete the listed set of seven: `pandadoc-documentation`, `pandadoc-engagement-tracker`, `pandadoc-followup-list`, `pandadoc-html-design` and `pandadoc-signing-velocity`.